**Why passing tasks still get their traces opened**

Removing one handoff between agents can degrade the handoffs next to it. That risk arises when a subagent is folded, that is, when its knowledge becomes a skill and its API calls become tools of the main agent. The safeguard is to inspect traces for all tasks in which that subagent's work runs alongside another agent's, passes included, and confirm that an id, date or eligibility result discovered on one side was really put to use on the other. This instruction, "Read the chain tasks", belongs to the fold step of Anthropic's single-agent-loop-kit.